`BetaManagedAgentsAutoPolicy.builder().build()` produces the object that stands for the `auto` permission policy of Claude Managed Agents (beta) in Java SDK 2.63.0 and later. It is handed to `.permissionPolicy(...)` on the `BetaManagedAgentsAgentToolsetDefaultConfigParams` builder, and the resulting default config is handed to `.defaultConfig(...)` on the toolset builder.

```java
var toolset = BetaManagedAgentsAgentToolset20260401Params.builder()
    .defaultConfig(BetaManagedAgentsAgentToolsetDefaultConfigParams.builder()
        .permissionPolicy(BetaManagedAgentsAutoPolicy.builder().build())
        .build())
    .addConfig(BetaManagedAgentsWebFetchToolConfigParams.builder().enabled(false).build())
    .addConfig(BetaManagedAgentsWebSearchToolConfigParams.builder().enabled(false).build())
    .build();
```

Under `auto`, a call can pause for approval. Unattended runs answer `deny`, and no run should answer `allow` to every paused call.